# Decision guide: sign out, remove or archive with the Anthropic Go SDK

Several beta methods under `client.Beta.Organization` in the Anthropic Go SDK (`anthropic-sdk-go`) end or withdraw something. Choose by the object that you want to act on.

**A user should be signed out.** Call `Users.SignOut(ctx, userID, anthropic.BetaOrganizationUserSignOutParams)`. The request is POST /v1/organizations/users/{user_id}/sign_out, and the return values are `(*anthropic.BetaOrganizationUser, error)`.

**A user should be removed at the organization level.** `Users.Remove` is the method. It is one of five on `client.Beta.Organization.Users`, alongside `Get`, `Update`, `List` and `SignOut`, all rooted at `/v1/organizations/users`. That service has no `New` counterpart for creating a user.

**A person should leave one workspace.** Use `Workspaces.Members.Remove`, which sends DELETE /v1/organizations/workspaces/{workspace_id}/members/{user_id}. Pass `userID` as the string argument, not the workspace ID. If the membership only needs reading or changing, `Members.Get` (GET) and `Members.Update` (POST) use the same path and argument and return `*anthropic.BetaWorkspaceMember`.

**A service account should leave one workspace.** Use `Workspaces.ServiceAccounts.Remove`, a DELETE on /v1/organizations/workspaces/{workspace_id}/service_accounts/{service_account_id}. Its string argument is `serviceAccountID`, as it is for the matching `Get` (GET) and `Update` (POST), which return `*anthropic.BetaServiceAccountWorkspaceMember`.

**The workspace itself should be retired.** `Workspaces` has no `Delete`. Call `Archive(ctx, workspaceID, anthropic.BetaOrganizationWorkspaceArchiveParams)`, which posts to /v1/organizations/workspaces/{workspace_id}/archive and returns `*anthropic.BetaWorkspace`.

```go
var mp anthropic.BetaOrganizationWorkspaceMemberRemoveParams
// *anthropic.BetaOrganizationWorkspaceMemberRemoveResponse
memberResp, err := client.Beta.Organization.Workspaces.Members.Remove(ctx, userID, mp)

var sp anthropic.BetaOrganizationWorkspaceServiceAccountRemoveParams
// *anthropic.BetaOrganizationWorkspaceServiceAccountRemoveResponse
accountResp, err := client.Beta.Organization.Workspaces.ServiceAccounts.Remove(ctx, serviceAccountID, sp)
```